**Starting an action from a component in the email agent demo**

A view of stored data in the email agent demo from `anthropics/claude-agent-sdk-demos` can do more than display it. In the proposed design, a React component can set off an action, one of the agent's operations, and pass parameters along. On the frontend this uses the `onAction(actionId, params)` prop, while the backend `ComponentContext` offers `triggerAction`, shown here in TypeScript. The UI State and Components Specification lists this capability as interactivity.

```typescript
triggerAction: (templateId: string, params: Record<string, unknown>) => Promise<ActionResult>;
```